A pricing-table builder for small software shops has Claude write a finished web page. During eval rounds the runner drops each page into a scratch folder, and by round two nobody remembers which page came from which conversation.

The `/claude-api hillclimb` workflow for Claude API apps ties a generated file to the turn that made it. The runner saves the HTML under the variant directory, meaning the folder for that round's version such as `v2/`. It then writes the assistant turn in the case's trace file (the verbatim conversation) like this:

```json
{"role":"assistant","content":"...","attachments":[{"kind":"html","ref":"v2/out/case_3.html"}]}
```

The `ref` is relative to the flow root, the parent of `v2/`. The full viewer renders the page below that turn, while the lite report only links the trace file. Because the turn has `attachments`, the full viewer suppresses its render toggle for fenced blocks in that turn's text.